**Do I put full URLs in the allowlist for a Managed Agents sandbox? I was about to enter `https://api.example.com:443/v1`.**

Drop the scheme, the port, and the path. In Claude Managed Agents (beta), a cloud environment defines the sandbox your agent runs in, and `limited` networking restricts its outbound traffic. The `allowed_hosts` array names the hosts that the sandbox can reach. Each entry is either a bare hostname or a wildcard pattern such as `*.example.com`. Your entry becomes `api.example.com`, as in this Python SDK call:

```python
environment = client.beta.environments.create(
    name="api-access",
    config={
        "type": "cloud",
        "networking": {
            "type": "limited",
            "allowed_hosts": ["api.example.com"],
        },
    },
)
```

The field is spelled `allowedHosts` in the Java and PHP SDKs and `AllowedHosts` in C# and Go.